An IT administrator at a school district, Ruth, looks after several Model Context Protocol (MCP) servers written by a contractor who has moved on. She hears that clients are starting to expect an expiry time on responses and fears the old servers will break.

The change is MCP proposal SEP-2549 (Final, created 2026-04-09), which adds `ttlMs`, a freshness lifetime in milliseconds, to results such as `tools/list` and `resources/read`. According to the proposal, existing servers that do not provide `ttlMs` continue to work unchanged, and no existing fields or behaviors are modified or removed. Clients that find the field missing SHOULD assume 0, meaning immediately stale, and rely on their own caching heuristics or notifications, as before.

Ruth can leave the servers running. A server updated to follow the proposal MUST provide `ttlMs` on those results. For protocol changes after finalization, the current MCP specification is authoritative.